**Q: I'll just pick any workspace for my App Attest integration now and move it when we sort out billing. That's fine, right?**

No, choose carefully now. An app integration, the Claude Console record that registers your iOS or macOS app for App Attest, belongs to exactly one workspace, and you can't change that workspace later. The workspace you select is the one billed for the app's Claude API usage.

Check one setting before you choose: App Attest doesn't work in a workspace where Anthropic Human Review is turned off. Select a workspace that has it on. The app then authenticates through the Claude for Foundation Models Swift package, which is in beta and requires the OS 27 betas.